**Q: I'm fairly new to Claude Code. I typed `claude purge` on its own, chose my repo from the menu that came up, and got a "Couldn't delete" message. I think I've sorted out the problem, so do I type exactly the same thing and pick from the menu again?**

This time, put the project's path on the command line. Leaving the path off `claude purge` is what brings up the interactive list of projects, and after a failed purge that started from that list, the rerun should name the project directly:

```bash
claude purge ~/work/my-repo
```

Swap `~/work/my-repo` for your repository's location. Before rerunning, make sure you have handled every item under `Couldn't delete`, by fixing its cause or following its instructions. If the failure happened on a Claude Code version before v2.1.339, also remove by hand any listed paths inside `~/.claude/projects/`, `~/.claude/tasks/`, `~/.claude/debug/` or `~/.claude/file-history/`.